**No request logs? Ask the Claude API what differs**

Without saved request bodies, you can't compare a conversation with its earlier state to explain a `prefix_binding_mismatch` entry, which flags a thinking block whose preceding content changed. You can provoke the 400 error on purpose instead, since its message may name the difference, such as `system`, `tools`, or the first message that differs. That sentence isn't always present. To get the error from a preserved thinking model such as `claude-sonnet-5-6`, resend the request with the beta header `thinking-binding-controls-2026-08-01` and `prefix_mismatch_behavior` set to `"error"`:

```json
{"thinking": {"type": "adaptive", "block_binding": {"prefix_mismatch_behavior": "error"}}}
```